**We add and remove tool definitions partway through a conversation. Worth worrying about before adopting Claude Mythos 5.2?**

Yes, review it first. Changes to `tools` were one of three things that the November 9, 2026 release notes told developers to look for before switching to Claude Fable 5.2 or Claude Mythos 5.2. The other two were changes to `system` and to earlier messages.

The reason was the API's prefix check. On both models, a request that failed this check got a 400 error when `prefix_mismatch_behavior` was left unset. That held on every account, so no account could count on different treatment. Anthropic listed it among four changes from Claude Fable 5.1 that could break existing code.